**Constructing `S3SessionStore`**

The `S3SessionStore` constructor, from the reference session-store examples of the Claude Agent SDK for TypeScript, accepts three fields: `bucket`, `prefix` and `client`. The `client` is an `S3Client` from `@aws-sdk/client-s3`. Once built, the store is supplied to `query()` as the `sessionStore` option. The class is reference code copied into the project and imported from a local file, since it is neither published to npm nor maintained as production code.

```typescript
import { S3Client } from '@aws-sdk/client-s3'
import { query } from '@anthropic-ai/claude-agent-sdk'
import { S3SessionStore } from './S3SessionStore.js'

const store = new S3SessionStore({
  bucket: 'my-claude-sessions',
  prefix: 'transcripts',
  client: new S3Client({ region: 'us-east-1' }),
})

query({ prompt: 'Hello!', options: { sessionStore: store } })
```